Late in a billing cycle, an application that had been running on a Claude Ultra plan's included API credits may find its Claude API calls no longer succeed because the linked organization has no credits of any kind remaining. Access resumes when the next monthly credits arrive or when more credits are bought. Until then, the text returned for those requests is `Your credit balance is too low to access the Anthropic API. Please go to Plans & Billing to upgrade or purchase credits.`